**When a subagent's API request fails for good**

A subagent in Claude Code can lose its API request permanently partway through a delegated task, for instance when the account reaches a usage limit or when every retry for a server error has been spent. The subagent then stops with its work unfinished. Before v2.1.199, Claude received the error text as though the subagent had returned it as its answer. From v2.1.199 onward, Claude Code labels the failure as `Agent terminated early due to an API error: <error detail>`.